**Offering Claude Opus 5.6 to your own customers under Legacy ZDR**

A company running a platform that offers Claude to its customers has two steps before its legacy zero data retention (Legacy ZDR) arrangement can serve Claude Opus 5.6. First, it asks its account team to confirm that it is eligible. Second, it agrees to additional terms. That second step falls away if previously signed terms cover the model, or, for non-promptable offerings, if the account team confirms there are no other kinds. The agreement in question is called the Platform Zero Data Retention terms.